**An install called something else, deployed another way**

A landscaping franchise gave its Claude Enterprise MCP tunnel the install name `crew-tunnel` and deploys it with Kustomize. Following a linked procedure, the developer meets Helm commands full of `mcp-tunnel` and wonders whether any of them apply.

They do, under the tunnel's default rules, which hold unless a step says otherwise. Helm commands assume the file `values.yaml` and the name `mcp-tunnel`. An install with another install name puts that name in place of `mcp-tunnel` in every step and command, on linked pages too. The rollout check becomes:

```bash
kubectl -n crew-tunnel rollout status deployment/crew-tunnel
```

As for the tool, Argo CD installs and `kubectl apply` installs, Kustomize included, follow the Helm instructions wherever their own tool has none. Docker Compose commands run in the install's deployment directory.